**Merging two result lists by rank**

Omar, a graduate student, tried adding embedding similarity numbers to Elasticsearch keyword scores, and one side dominated his merged list. He needs another way to combine them before passing chunks to Claude.

The Claude Cookbook guide "Enhancing RAG with contextual retrieval" (September 13, 2024) uses weighted Reciprocal Rank Fusion, which works from rank positions rather than raw similarity or BM25 scores. Its Python function `retrieve_advanced` gives a chunk one term for each list that contains it and nothing for a list that lacks it.

```python
score = 0
if chunk_id in ranked_chunk_ids:
    index = ranked_chunk_ids.index(chunk_id)
    score += semantic_weight * (1 / (index + 1))
if chunk_id in ranked_bm25_chunk_ids:
    index = ranked_bm25_chunk_ids.index(chunk_id)
    score += bm25_weight * (1 / (index + 1))
```

With the default weights of 0.8 and 0.2, a chunk ranked first semantically and second in BM25 scores 0.8 + 0.1 = 0.9. One ranked first only in BM25 scores 0.2.